**Q: `runner_pool_id` is null. That means the session wasn't self-hosted, right?**

Not necessarily. In the Compliance API feed (GET `/v1/compliance/activities`), `runner_pool_id` appears on `ccr_session_created`, `ccr_session_updated` and `ccr_session_deleted`. It identifies the self-hosted runner pool, for example "ccpool_01HX...", that the Claude Code session was created on, or was on when it was updated or deleted.

A null value has three possible causes:

1. The session was not on a self-hosted runner pool.
2. The session's pool is not known.
3. The event was recorded before the field was introduced.

A populated value tells you which pool the session was on at the time of that event. A null alone cannot prove that the session ran outside a self-hosted pool.